An M&A counsel looks at a third-party consent due in 20 days and wonders whether it deserves worry yet. Nothing is overdue, but the consent is expected to take 30 days.

The closing-checklist skill in Anthropic's claude-for-legal corporate-legal plugin gives Claude a rule for this. For each blocking item, Claude is told to estimate the time to complete it and compare that estimate with the time remaining. An item is at risk when:

```
(due date - today) < estimated time
```

With 20 days left and a 30-day estimate, the consent meets the test, so it is at risk well before its deadline passes. A certificate that takes 2 days and is due in 20 does not meet it. The skill places at-risk items at the top of every status report, under the heading "🔴 Blocking and at risk," where the counsel sees them first.